Connector first, plugin second: an owner of the Claude organization follows that order, starting with the Salesforce connector and then adding the plugin. Individual users also have a step to complete, because every one of them signs in with a Salesforce account of their own. These are the getting-started steps for the Salesforce in Claude plugin.